Devon maintains an open-source charting library and had set Claude Code to rework its documentation over and over. He decided to stop it, and he also wanted to note in his work log how many rounds it had reached.

The Ralph Loop plugin, which loops Claude on one unchanging prompt, gives him both through its cancel-ralph command. When `.claude/ralph-loop.local.md` exists, the command tells Claude to do three things in order. First, Claude reads that file to get the current iteration number from its `iteration:` field. Second, it removes the file with Bash:

```bash
rm .claude/ralph-loop.local.md
```

Third, it reports "Cancelled Ralph loop (was at iteration N)", where N is the iteration value. If the field held 7, Devon would see "Cancelled Ralph loop (was at iteration 7)".